**What is the variance-analysis skill in Anthropic's finance plugin actually for?**

The variance-analysis skill ships in the finance plugin of Anthropic's GitHub repository anthropics/knowledge-work-plugins. It breaks a financial variance into the drivers behind it and supports that breakdown with narrative explanations and waterfall analysis. Its description names four uses: analyzing budget vs. actual, looking at period-over-period changes, examining revenue or expense variances, and preparing variance commentary for leadership. The argument hint shows the input it expects, a line item, a period and a basis of comparison:

```
argument-hint: "<line item> <period> vs <comparison>"
```

The skill helps with variance analysis workflows but does not give financial advice, and qualified financial professionals should review its analyses before they are used in reporting.